**What should a beat write-up look like under the earnings-analysis skill?**

The skill, part of the earnings-reviewer plugin in Anthropic's financial-services repository, shows the format with sample figures. A bold headline names the size of the beat and its driver, and the paragraph below opens by quantifying the variance in dollars and percent against both the analyst's own estimate and consensus:

```
■ **Revenue Beat by 3% Driven by Strong DTC Performance**

Revenue of $13.5B exceeded our estimate of $13.1B by $400M (3%) and consensus
of $13.2B by $300M (2%).
```

DTC stands for Direct-to-Consumer. The paragraph then compares the driver's growth with estimates: in the sample, DTC channels grew 18% year over year versus a 12% estimate. It also cites management's explanation, which in the sample is strong digital demand and successful product launches.